Right after refreshing her museum's Claude plugin for staff, Fatima spots a typo in it. A colleague fixes it on the default branch within moments. Fatima, an Owner, tries to refresh again and gets a message, **You synced recently**, instead of a new version. She wonders whether she has broken the connection to the repository.

The message calls for a short wait. It can appear when an Owner re-syncs a plugin marketplace, the repository that lists the organization's plugins, in claude.ai organization settings on a Team or Enterprise plan. The message states a number of seconds. Fatima waits that long, opens the menu in the marketplace's row once more, and selects **Re-sync** again, or **Check for updates** if her menu uses that label. Members then get the version on the default branch, typo fixed.